Getting metrics out of analytics dashboards is something Claude in Chrome can be used for. Anyone who needs those numbers can find a matching example on Claude Academy at academy.claude.com/use-cases, where a 10-minute entry with the Product tag addresses the task. Its title is "Pull metrics from analytics dashboards".